**Q: We have a dummy tool that never executes. We force Claude to "call" it just so we can read invoice fields as JSON from its arguments. The new model rejects the forcing. Now what?**

Use structured outputs. What you want is Claude's response itself in a fixed JSON shape, and structured outputs is the Claude API's replacement for a forced call made for that purpose. Use it with `tool_choice` at `auto`, the default.

The rejection comes from a Claude model that doesn't support forced tool use. Such models accept only `auto` and `none`, and they answer the types `any` and `tool` with a 400 `invalid_request_error`:

```text
tool_choice: type "tool" and "any" are not supported for this model.
```

Strict tool use addresses a different goal, keeping tool inputs schema-valid.